**I set `syncClaudeAiSkills` to `true` in our managed settings to force it on for everyone, yet one developer has it off. Don't managed settings always win in Claude Code?**

Not for this key. `syncClaudeAiSkills`, `syncClaudeAiPlugins` and `useAutoModeDuringPlan` can only deny. A `false` from any admin source (remote settings, an MDM or OS-level policy, or a managed settings file) turns the behavior off, and a developer can turn it off on their own machine with a `false` in user or local settings. Check those places for the `false`.

`useAutoModeDuringPlan` has one exception. If the developer leaves the user or local file out with an option such as `--setting-sources`, the `false` in that file doesn't count. Ignoring a left-out file requires Claude Code v2.1.314 or later.